A translation agency runs book-length manuscripts through several Claude models, and its engineer wants long translations to continue after a cutoff, where today they start over. First he must check which of his pipelines qualify.

The feature is Resumable Messages, a beta (header `resumption-2026-10-08`) that lets a response pause and be resumed with a token. It supports these model IDs:

* Fable: `claude-fable-5-2`, `claude-fable-5-1`, `claude-fable-5`
* Mythos: `claude-mythos-5-2`, `claude-mythos-5-1`, `claude-mythos-5`
* Opus: `claude-opus-5-6`, `claude-opus-5-5`, `claude-opus-5`, `claude-opus-4-8`
* Sonnet: `claude-sonnet-5-6`, `claude-sonnet-5-5`, `claude-sonnet-5`
* Haiku: `claude-haiku-5-5`

His pipelines on `claude-sonnet-5-5` and `claude-haiku-5-5` are both covered. Among Opus models numbered 4, the list contains only `claude-opus-4-8`, so he compares each configured model ID with the list exactly.